`axt-verify` sorts every Access Transparency event it checks against the beta transparency log into one of four outcomes. Verified means a leaf rebuilt from the served event is committed at the event's index in the signed log. Pending means the index lies beyond the latest published checkpoint. Not logged means the event came without an index. Failed is a verification failure. Alongside a count per outcome, the report prints your origin, the verified checkpoint's tree size and root hash, and the tree size the append-only check began from. `--json` renders it as one JSON object per line.